Roughly a third off the bill on a long run, and no savings at all on a short one: those were Anthropic's measured results for having the server summarize a Claude API conversation and continue from the summary. Session length decides the outcome, since a session has to grow long enough to need summarizing before the step pays for itself. This server-side edit is called compaction, and it suits long agent sessions.